**Q: I ran a skill in Claude Code that edited a bunch of files in the background, hated the result, and used `/rewind`. Half the changes are still there! Did rewind fail?**

It worked as designed. A skill with `context: fork` runs in a subagent, and when that subagent runs in the background, it applies its edits outside your session's checkpoints, which `/rewind` relies on. After such a run, `/rewind` restores only the files that Claude had already edited in your conversation. Edits the skill made to any other files stay in place.

Use git to revert those remaining files. Keep this in mind in an interactive terminal session, where a forked skill runs in the background by default unless it sets `background: false`.